Jamal, a front-end developer, keeps both Chrome and Edge open, each with Anthropic's browser extension. Some days he isn't sure whether Claude Code is still linked to a browser, or to which one, and his habit has been to quit and restart the session.

The `/chrome` command in Claude Code handles this, and he can run it at any time. It checks the status of the connection to the Claude in Chrome extension, manages permissions, reconnects the extension, and lets him choose which connected browser to use:

```text
/chrome
```

If more than one browser is connected and Jamal hasn't chosen one, Claude asks him to pick one when a browser action starts. Selecting a browser through `/chrome` beforehand settles that choice ahead of the task.